**I'm streaming Claude responses in Java and appending every text chunk to a StringBuilder to rebuild the reply. That's the normal way to do it, right?**

No, the Claude Java SDK has a helper for that job, and you shouldn't join the deltas (the incremental pieces of the reply) yourself. `MessageAccumulator`, in `com.anthropic.helpers`, takes the streaming events and builds the final message from them: the content, the tool calls, the stop reason and the usage. A `StringBuilder` filled with text chunks holds only the text, so the other three would be missing.

```java
MessageAccumulator accumulator = MessageAccumulator.create();
try (StreamResponse<RawMessageStreamEvent> streamResponse = client.messages().createStreaming(params)) {
    streamResponse.stream().forEach(accumulator::accumulate);
}
Message message = accumulator.message();
```

If you stream through `client.beta().messages()`, the class to use is `BetaMessageAccumulator`.